**Q: My agency just handed me admin access to a brand-new Claude for Government deployment. What has to be done before my colleagues can use Claude?**

Start with the tenant setup wizard. It is built for tenant administrators who have just been given access to a new Claude for Government deployment and need to get it ready for the rest of the agency. The wizard walks you through five things that must be in place before everyone else can use Claude:

1. A verified email domain.
2. A connection to your identity provider.
3. At least one organization.
4. Seats for that organization.
5. A routing rule, which places people in that organization when they sign in.

The wizard presents these in that order.